**`extra_dispatch` and the lead's subagent tools**

`extra_dispatch` is an argument of `run_agent`, the agent runner defined in the Claude Cookbook recipe "Async multi-agent orchestration" (June 2026, Anthropic Python SDK). It is a dictionary that maps a tool name to the async Python function handling calls to that tool. For the lead in the async subagents pattern it has three entries: `_create` spawns helper tasks, `_status` lists each helper's status, and `_kill` cancels running helpers.

```python
extra_dispatch={
    "create_subagents": _create,
    "get_status": _status,
    "kill_subagents": _kill,
}
```